An IT team that configures a gateway between the Claude Office add-ins and Microsoft Foundry (the path enabled by `azure_base_url`) has two headers to account for. One has to be permitted in the gateway's CORS preflight response and then passed on to Foundry. The other appears when keyless sign-in with Microsoft Entra ID is in use, and it has to be permitted in the preflight too. The header that must be both allowed and forwarded is `anthropic-beta`, and the one that accompanies keyless sign-in is `authorization`.